**Q: I figured Claude Code retries any MCP server that fails at startup. So why did my WebSocket server get only one attempt?**

First-connection retries cover only HTTP and SSE servers. When one of those Model Context Protocol (MCP) servers fails its first connection with a transient error, such as a 5xx response, a refused connection, or a timeout, Claude Code retries up to three times and marks the server as failed if it still can't connect.

A WebSocket server's first connection gets no such retries, and neither does a stdio server's. To try your WebSocket server again in an interactive terminal session, open `/mcp`, go to the server's menu, and select **Reconnect**.